The search for a cheaper setup behind a library's book-recommendation chat, which runs on Claude, has finished by its own rule. Still uneasy, the developer queues three more model and effort combinations overnight "to be sure".

She should cancel them. In an eval-driven cost-reduction search, the model×effort walk probes cells, which are pairs of a model and an effort setting. It ends when no unprobed cell projects under the cost of the incumbent (the best configuration so far) and the extension trigger, its signal to go further, is quiet. At that point the incumbent is the answer, and additional probing for reassurance is a mistake.

If she wants information that the walk does not supply, there is one sanctioned way to buy it: the declared quality-reference cell, the model and effort pair named as the reference for quality. That cell sits outside the walk, and ad hoc extra probes are no substitute for it.